**`sessions.update()` on the `agent` field with runs open**

`sessions.update()` can change the `agent` of a Claude Managed Agents session (beta), but it returns 400 with `workflow_run_open` while any dynamic workflow run is open. A workflow run is a multi-thread job started by the agent, and it counts as open whether it is paused or not. Interrupting the session doesn't clear the error, since an interrupt ends no run. Two routes work: ask the agent to stop its runs, or wait for `workflow_run.status_ended` from every run. A paused run might not reach that event on its own.